A bookkeeper who looks after several small shops wants Claude to turn her routine chores into reusable automations, but she worries they will either sit unused or misfire when nobody is watching. Anthropic's Small Business plugin, published in the GitHub repository anthropics/knowledge-work-plugins, addresses both worries in its build-agent skill. That skill includes a reference file, gotchas.md, which lists failure modes "that produce a skill nobody uses, or one that does damage unattended." Each gotcha follows the same shape: a short reason why it matters, then a bad example and a good example. The entries cover problems such as hardcoding one example, gating every step, skipping the test run, duplicating an existing skill and leaving out a fallback. The file is at `small-business/skills/build-agent/reference/gotchas.md`.